**`squeue` and `sacct` in Binder Gauntlet's Route B**

`squeue` and `sacct` are the Slurm commands that Binder Gauntlet's cluster README (anthropics/life-sciences) names for monitoring Route B, in which each binder design GPU step is a batch job. Together they give a job's status and the reason for a failure, in these forms:

```bash
squeue -u $USER
sacct -j <id> --format=State,Elapsed,MaxRSS
```

The first is limited to the current user, and the second takes a job id and requests the fields State, Elapsed and MaxRSS.